**Q: I assumed Claude's skill analytics were live, so I built a dashboard that asks for today's numbers. It errors. And last week's figures shifted slightly after I saved them. Is something broken?**

Nothing is broken, because the data isn't live. Skill usage from the Claude API's `GET /v1/organizations/analytics/skills` endpoint (Claude Enterprise plan, `read:analytics` key) is typically available with a 1-day lag, and the exact lag varies by query. When you request a date that is too recent, the error names the latest available day, so your dashboard can retry with that date.

The shifting figures are also expected: the numbers may be revised by a few percent over the following days. If you store them, fetch recent days again later instead of treating the first result as final.